**After Anthropic's roles are gone from our S3 bucket, who cleans up the files, and do the transcripts stop expiring?**

You clean them up. Taking away Anthropic's access to a customer-owned Amazon S3 bucket used with Enterprise Frontier Safeguards (EFS, in beta) deletes no data. Sealed Safety Data remains in the bucket until you delete it yourself.

Transcripts and Safety Cases behave differently, and they don't stop expiring. In a bucket that holds them, the bucket's lifecycle rules go on expiring those files after the IAM roles are removed, until you change the rules. If you want to hold on to those files, change the lifecycle rules.